**My bulk invite job gets a lot of 400s. How do I distinguish "already a member" from other failures?**

Check `error.details.error_code` in the response body. The Claude API's Create Invite endpoint (`POST /v1/organizations/invites`, beta organization API) puts a specific code there. Seven codes come with HTTP status 400: `already_member`, `cannot_invite_emails_with_unverified_domains`, `email_domain_not_allowed`, `invite_already_exists`, `org_member_limit_exceeded`, `rbac_group_grants_owner_access`, and `rbac_group_owner_access_unconfirmed`. One code, `sandbox_egress_restricted`, comes with HTTP status 403. Because seven codes share the 400 status, the status alone won't separate them; match on `already_member` for your case. The endpoint can also return the API's general HTTP errors, so include a fallback branch for responses that carry none of these eight codes.